Her shift ends in ten minutes, and Amara has spent the past hour on a customer's single sign-on failure, a 403 error on the callback URL. She hasn't solved it, so a senior colleague will take over. She wonders what to leave behind so that he doesn't start from zero.

Two best practices in the `/ticket-triage` skill of Anthropic's customer-support plugin answer this. One is to write internal notes that help the next person pick up context quickly. The other is to include what has already been checked or ruled out, in order to avoid duplicate investigation.

Amara's note therefore describes the problem and the error the customer sees. It then lists each thing she checked and each cause she eliminated, so her colleague can skip those steps and continue from where she stopped.